**My helper assembles Claude API beta names from parts. Reviewer objects. Who's right?**
*It joins a feature slug and a date, since betas look like `feature-name-YYYY-MM-DD`. Seems tidy to me.*

Your reviewer is. That pattern describes what beta names typically look like; it isn't a rule that yields valid names. The context editing beta shows the risk, because its name starts with `context-management`, not with the feature's title. An invalid name makes the Claude API return a `400` error. Copy the whole string from the feature's documentation and pass it unchanged, as in this Python SDK call:

```python
client = Anthropic()

response = client.beta.messages.create(
    model="claude-opus-5-6",
    max_tokens=1024,
    messages=[{"role": "user", "content": "Hello, Claude"}],
    betas=["context-management-2025-06-27"],
)
```